**Reading an `rbac_group_` record**

An `rbac_group_` ID identifies a group record in the Claude Compliance API:

```json
{
  "id": "rbac_group_01P9qRsTuVwXyZa2BcDeFgHjK",
  "name": "Engineering",
  "description": "Engineering team members",
  "source_type": "scim",
  "roles": ["rbac_role_01N2pQrS8tUvWxYz5AbCdEfGh"],
  "created_at": "2025-06-01T10:00:00Z",
  "updated_at": "2025-06-15T14:30:00Z"
}
```

Here `source_type` is `scim`, meaning the group was synced from an external identity provider through SCIM (System for Cross-domain Identity Management). A group created manually through claude.ai shows `direct`. Entries in `roles` are the IDs of assigned roles and match those from List Compliance Roles.